One string is all a Claude Fable 5 agent must pass in order to have text displayed before its task finishes. A tool schema for this purpose therefore needs a single required field, `message`, plus a description naming the intended uses: progress updates, partial results and content to be seen exactly as written. The resulting JSON definition is the `send_to_user` tool:

```json
{
  "name": "send_to_user",
  "description": "Display a message directly to the user. Use this for progress updates, partial results, or content the user must see exactly as written before the task finishes.",
  "input_schema": {
    "type": "object",
    "properties": {
      "message": {
        "type": "string",
        "description": "The content to display to the user."
      }
    },
    "required": ["message"]
  }
}
```